**Does the variance-commentary skill in anthropics/financial-services give me a written summary too, or did I misunderstand and it's just the table?**

You get both. The output of the variance-commentary skill, which is part of Anthropic's month-end-closer plugin, has two pieces. One is the commentary table, with a row for each flagged P&L or balance-sheet line showing its current, prior and budget values, its variances and a one-sentence driver explaining why it moved. The other is a short narrative of 3–5 sentences that summarizes the period's biggest movers. The table covers every flagged line, while the narrative is limited to the largest movements. The skill is meant for the month-end close package and management reporting.